Cache read pricing in Claude's prompt caching depends on the model, so each model's rate has to be looked up separately. Four models charge 2.5% of their base input price: Claude Fable 5.2, Fable 5.1, Mythos 5.2, and Mythos 5.1. Another four charge 5%: Claude Opus 5.6, Opus 5.5, Sonnet 5.6, and Sonnet 5.5. Any model outside these groups charges 10%.